A roofing company's owner keeps his sales pipeline in a system that his new assistant cannot connect to directly, and he has no wish to migrate. The smb-onboard skill in Anthropic's Small Business plugin covers tools that have no connector. It has Claude offer a Zapier connection and a fallback, give each trade-off in one line, and leave the decision to the owner. It never suggests switching to a CRM (the tool for tracking leads and customers) that the plugin happens to support.

The skill's example uses Pipedrive, where Claude says there is no connector yet. One option is connecting through Zapier, which takes about ten minutes of setup, after which lead scoring and drafted follow-ups work from inside Pipedrive. The other is exporting leads as a CSV whenever the owner wants a call list. Claude ends with "Which do you prefer?"